# Questions and answers: signed-credential types in Claude Tag custom connectors

**Which credential types involve signing, and when does each apply?**
Two of them are covered here. **AWS SigV4** serves AWS service APIs such as S3, Lambda, and DynamoDB: Agent Proxy derives the service and signing region from the hostname and signs at the boundary, which keeps the keys away from both the model and the sandbox. **OAuth 2.0 JWT bearer** serves APIs, Salesforce among them, that hand back an access token in return for a JWT signed with your private key.

**A non-AWS API uses Signature Version 4. Does the AWS SigV4 type cover it?**
No. Agent Proxy can't sign requests to a non-AWS API that uses Signature Version 4.

**What goes in the JWT bearer type's Private key (PEM) field?**
An RSA private key, PEM-encoded, with no passphrase. It begins with `---BEGIN PRIVATE KEY---` or `---BEGIN RSA PRIVATE KEY---`.

**My identity provider gave me JSON instead. Can I paste that?**
Convert it to PEM first. Okta and similar providers export a JWK, which is a JSON object, by default.

**Will the form warn me about a wrong key?**
Not while you enter it, because the format isn't checked. An unconverted JWK, a non-RSA PEM key, and a passphrase-protected key all fail when you save.

**Saving shows "Failed to create egress credential. Check your inputs and try again." What now?**
The message names no cause. Check every host in **Allowed websites** against the host rules. On an OAuth 2.0 JWT bearer connector, also confirm that the key is PEM-encoded RSA without a passphrase. Then save again.